**My logs group Claude's tool calls by `name`, and every text editor call lands in the same bucket. How do I separate reads from writes?**

Group by the `command` field. Every operation of the Claude API's text editor tool (type `text_editor_20250728` for Claude 4 and later models) arrives under the single name `str_replace_based_edit_tool`. The `input` object of the `tool_use` block says which operation it is:

```json
{
  "type": "tool_use",
  "id": "toolu_01A09q90qw90lq917835lq9",
  "name": "str_replace_based_edit_tool",
  "input": {"command": "view", "path": "primes.py"}
}
```

`command` is `view`, `str_replace`, `create` or `insert`. A `view` examines a file or lists a directory, while the other three replace text, make a new file or add text. The target comes from `path` in that same `input`, and your handler branches on `command` too.